When Claude Desktop treats a model as 200K tokens although the provider behind the LLM gateway serves it with 1M, the fix follows how the app learns about its models. If it discovers them from the gateway, two changes are needed: a 1M-token mark on the model in the gateway's model list, and the `modelPrefer1mContext` setting. If the administrator lists them in `inferenceModels`, a larger context window is set for the model instead. Either route declares the larger window, and it is repeated per model.